Each agent taking part in a workflow run consumes tokens, so starting runs for tasks that do not require one spends tokens without need. In the Claude Managed Agents beta, an agent with dynamic workflows enabled learns when to start a run from the developer's instructions. Those instructions should reserve runs for work that calls for them, such as a task with many pieces. In practice, the when-to-run line in the agent's `system` prompt must not be unconditional.